**Measuring how much a Claude Code compaction shrank a conversation**

Comparing a conversation's size before and after compaction takes two approximate token counts, which Claude Code exports through OpenTelemetry as `pre_tokens` and `post_tokens`. The same record says whether the compaction was `"auto"` or `"manual"` in `trigger`, whether it worked in `success` (`"true"` or `"false"`), and how long it ran in `duration_ms`. A failed compaction also carries its error message in `error`. Claude Code writes this record once compaction completes, under the event `claude_code.compaction` with `event.name` `"compaction"`.